**Worked example: one vision function, two image origins (Claude API, TypeScript)**

A product catalog tool asks `claude-opus-5-6` to describe photos. Some photos are already hosted at web addresses, and others are PNG files on the machine running the script. The Claude API covers both cases through the `source` object of an image content block.

For a hosted photo, set `source.type` to `"url"` and give the address in `url`. For a local file, read the bytes, convert them with `.toString("base64")`, and set `source.type` to `"base64"` together with `media_type` and `data`.

```typescript
import Anthropic from "@anthropic-ai/sdk";
import fs from "fs";

const client = new Anthropic();

async function describe(location: string) {
  const source = location.startsWith("https://")
    ? { type: "url" as const, url: location }
    : {
        type: "base64" as const,
        media_type: "image/png" as const,
        data: fs.readFileSync(location).toString("base64"),
      };

  return client.messages.create({
    model: "claude-opus-5-6",
    max_tokens: 16000,
    messages: [
      {
        role: "user",
        content: [
          { type: "image", source },
          { type: "text", text: "Describe this image" },
        ],
      },
    ],
  });
}

await describe("https://example.com/image.png");
await describe("image.png");
```

Only `source` varies between the two calls. The rest of the request is shared: the regular `client.messages.create` method, a message with `role: "user"`, and a `content` array holding the image block followed by the text block with the instruction. The first call sends `{ type: "url", url: "https://example.com/image.png" }`, while the second embeds the encoded contents of `image.png` in the request.